# Where is it configured? A map of Claude admin controls

An administrator looking for a setting first has to know where it lives. Here are three places, as announced in October 2026.

**The Claude Console's Capabilities page governs web tools.** From October 20, 2026, organization admins could turn web fetch off there or, with it on, set allowed or blocked domains. Turning it off makes a Messages API request that includes the web fetch tool fail with a 400 error, whereas a `web_fetch` call in a Claude Managed Agents session returns an error result to the agent.

Managed Agents adopted this page's settings step by step. Sessions followed **Allow web search** from October 6 and the web search domain restrictions from October 14. Web fetch domain restrictions were announced on October 20. The page is one of two filters, since the agent's own tool may also define `allowed_domains` or `blocked_domains`. A search result reaches the agent only if both filters allow it, and a fetched URL must pass both, even when it was reached by a redirect.

**Google Cloud IAM governs one route to Claude.** Claude Models on Google Cloud (Anthropic managed), launched October 22, is the Claude API run by Anthropic and reached through your Google Cloud project. IAM controls access, and billing goes through Google Cloud Marketplace.

**The Claude Tag API manages Claude Tag settings in Slack.** In beta from October 23 for Claude Enterprise organizations, its `/v1/organizations/claude_tag/` endpoints read and change settings on Slack channels and workspaces, attach Access bundles, and show which settings apply in a channel along with the origin of each. Claude Platform (Claude Console) organizations could not use it.